**Rolling one working configuration out to more devices**

An administrator who has connected one copy of Claude Desktop on 3P to Claude Models on Google Cloud (Anthropic managed), Anthropic's Claude API billed through Google Cloud, can set up further devices from that configuration. The settings travel as a file deployed through MDM, the organization's device management tooling. Target devices must run 19.9903.0 or later, rising to 19.28495.1 when in-app Google sign-in is used. To get the file, open **Developer > Configure Third-Party Inference…** again on the configured device and click **Export**.